For the terminal side of SumUp payments, such as an in-person point-of-sale app that uses a card reader, a developer may need details on the Android Reader SDK, iOS Terminal SDK, Tap to Pay, Cloud API or Payment Switch. Reference documentation on each of these five terminal solutions ships with the SumUp plugin, available in the Claude plugin marketplace on claude.com.